**I installed the Zoom plugin from Anthropic's knowledge-work-plugins repo and figured I could run the Android Virtual Agent skill myself, like `/start` or `/debug-zoom`. Is that right?**

No. Unlike those slash workflows, `virtual-agent/android` is marked as not user-invocable. Its frontmatter, the metadata block at the top of the skill file, sets that flag and lists five trigger phrases:

```yaml
user-invocable: false
triggers:
  - "virtual agent android"
  - "android webview zva"
  - "zoomCampaignSdk:ready android"
  - "support_handoff android"
  - "javascriptinterface"
```

Two of the phrases describe the scenario in general terms, namely "virtual agent android" and "android webview zva". The other three are built around technical terms: `zoomCampaignSdk:ready`, `support_handoff` and `javascriptinterface`. All five relate to the skill's topic, which is Zoom Virtual Agent integration on Android via WebView.